A newly hired health and safety coordinator asks a colleague what the work looked like before an AI system analyzed site events. Anthropic's case study of Presien describes that period. Before Presien created its /loop platform with Claude, safety workflows were manual and reactive. Managers sifted through dashboards and video clips to assess risk, a process that didn't scale while machines kept collecting thousands of data points for teams already buried in review. Reports were compiled by hand, and safety briefings were often generic. There was no way to gain insights across a project, to cross-reference alerts against regulations, or to catch compliance issues before they became incidents. Presien's CEO, Mark Richards, said this is what led the company to Claude.